**Could you give me a checklist for applying the Terraform version of Claude's EFS bucket setup?**

For Enterprise Frontier Safeguards (EFS, in beta) customer-owned storage on Amazon S3:

1. Have Terraform 1.5 or later and version 5 or 6 of the AWS provider.
2. Put the file, unedited, in an empty folder, because Terraform loads every `.tf` file it finds there.
3. Confirm that this command shows the bucket's AWS account:

```bash
aws sts get-caller-identity
```

4. From that folder, run the prefilled commands from the Claude Console's **Connect storage** dialog.
5. Read the plan before typing `yes`, on this apply and on each later one. If the first plan shows anything to destroy, stop.